**Finance keeps asking me to copy our Claude spending numbers into a spreadsheet by hand. Please tell me this can be scripted.**

It can. Anthropic released the Usage and Cost API on August 18, 2025, so that administrators could programmatically monitor their organization's usage and cost data. A script built on it can replace your manual copying. The release was aimed at administrators, so involve one from your organization if you don't hold that role.

The same day, Anthropic added a new endpoint to the Admin API for retrieving organization information. The two additions answer different questions: the Usage and Cost API reports what your organization used and what it cost, while the Admin API endpoint returns information about the organization itself.